`left_mouse_down`, `left_mouse_up` and `left_click_drag` are mouse actions in the Claude Messages API computer toolset. `left_mouse_down` presses and holds the left mouse button at the current cursor position, and `left_mouse_up` releases the left mouse button. `left_click_drag` clicks and drags the cursor from `start_coordinate` to `coordinate`. Their input types are `ComputerLeftMouseDownInput`, `ComputerLeftMouseUpInput` and `ComputerLeftClickDragInput`.